Deletions are the one type of memory change that a canceled self-hosted worker in Claude Managed Agents (beta) leaves unsent. When cancellation arrives during a session with memory stores attached, the worker uploads new files and changed files, then removes the store directories from the host. Any memory the agent deleted remains in the store, except where an earlier sync had already deleted it there.